**`notifications/prompts/list_changed` (MCP 2026-07-28)**

`notifications/prompts/list_changed` is a notification method in the Model Context Protocol (MCP) 2026-07-28 specification, with the schema type `PromptListChangedNotification`. It travels from server to client and reports that the list of prompts the server offers has changed. The notification is optional. A client receives it only on a `subscriptions/listen` stream, and only when the client asked for it through the `promptsListChanged` filter field.

```json
{
  "jsonrpc": "2.0",
  "method": "notifications/prompts/list_changed",
  "params": {
    "_meta": {
      "io.modelcontextprotocol/subscriptionId": "listen-1"
    }
  }
}
```